The owner of a regional landscaping company wanted one place to ask what the business owed, what customers owed it, and where its money was going. The company already kept those records in BILL, and the owner already worked in Claude most days.

BILL has a listing in the Claude marketplace at claude.com/marketplace/plugins/bill, under the tagline "Finance answers, where you are". The listing says that connecting BILL to Claude gives visibility into a company's payables, receivables and spend. Those three areas match the owner's three questions: payables are the amounts the company owes, receivables are the amounts owed to it, and spend is the money going out through items such as card transactions. To make the connection, the owner opens the BILL listing and selects "Add to Claude".